Ten minutes appears twice among the defaults of the Anthropic Go SDK, and both times it is counted per attempt at a request. One is how long a non-streaming Messages attempt may run before it times out. The other is the longest that the default HTTP client waits for response headers, on any Claude API request. A stream's total length is bounded by neither. A developer who wants an upper limit on the entire call supplies it by passing a context with a timeout, for instance one built with `context.WithTimeout`.